# Worked example: streaming through a fallback in the Claude Python SDK

A coding assistant streams its replies as they are generated and should keep going if the first model refuses. Client-side fallback, the beta SDK middleware that retries refusals on listed models, supports streaming on the beta Messages methods.

```python
from anthropic import Anthropic, BetaFallbackState, BetaRefusalFallbackMiddleware

client = Anthropic(
    middleware=[BetaRefusalFallbackMiddleware([{"model": "claude-opus-4-8"}])],
)
state = BetaFallbackState()

with (
    state,
    client.beta.messages.stream(
        model="claude-opus-5-5",
        max_tokens=1024,
        messages=[
            {
                "role": "user",
                "content": "How do I prevent buffer overflows in C?",
            }
        ],
    ) as stream,
):
    for text in stream.text_stream:
        print(text, end="", flush=True)
    response = stream.get_final_message()
print("\nServed by", response.model)
```

Suppose `claude-opus-5-5` refuses and the middleware retries. The events from `claude-opus-4-8` are added to the stream that is already open, so the same `for` loop over `stream.text_stream` prints them. When the loop finishes, `stream.get_final_message()` returns the final message, and its `.model` identifies the model that served the reply.

The `state` object entered in the same `with` statement belongs to this one conversation. It records that `claude-opus-4-8` took over, and if the assistant enters the same object for each following request, those turns skip `claude-opus-5-5`. A different conversation gets its own `BetaFallbackState()`.

One check remains the application's job. Certain refusals are not retried in a stream, so the code should still look at the stop reason before treating the output as an answer.